A graduate student has learned that Allotrope Simple Model (ASM) wraps sample details and instrument settings in nested documents, and she wonders whether the readings themselves need a wrapper too. The Field Classification Guide of the instrument-data-to-allotrope skill, from the bio-research plugin in anthropics/knowledge-work-plugins, says they do not. A measurement value such as absorbance or volume goes directly on the measurement document, the record for one individual measurement. The nested documents have other jobs: `sample document` describes what was measured, and `device control aggregate document` describes how the instrument operated. In the guide's example, the volume sits beside the device wrapper at the top level:

```json
{
  "measurement identifier": "TEST_001",
  "device control aggregate document": {
    "device control document": [{
      "device type": "liquid handler",
      "device identifier": "Pod1"
    }]
  },
  "aspiration volume": {"value": 26, "unit": "μL"}
}
```